Forgetting the beta header on a Claude API organization webhooks call produces a `404`, so check that `anthropic-beta: webhooks-2026-10-07` is being sent. The same status appears when the request authenticates with an unaccepted kind of credential, or when its `webhook_endpoint_id` matches none of the organization's endpoints. Two organization-level conditions also yield `404`: Anthropic has not turned the feature on, or the organization has HIPAA readiness enabled.